A bioinformatics lab's sequence-cleaning agent needs outside libraries, and the developer can either declare them up front or let the agent fetch what each job calls for. The network setup in a `limited` Claude Managed Agents (beta) cloud environment differs between the two.

Declaring them means listing them in the environment's `packages` setting (C# and Go: `Packages`). An environment that lists packages there requires `allow_package_managers` to be `true`. That value opens the package manager hosts to sandbox code, including every repository and path on `github.com`, `gitlab.com` and `bitbucket.org`.

If the agent installs packages while it runs, `allow_package_managers` stays `false` and `allowed_hosts` names only the registry hosts it needs. A Python `networking` value for that case:

```python
networking = {
    "type": "limited",
    "allowed_hosts": ["registry.example.com"],
    "allow_package_managers": False,
}
```